**Feature flags and the account name used to be templated into my prompt. Can I just move them into the opening message instead?**

Not if that opening message is rebuilt from current values. For preserved thinking, where the Claude API checks each `thinking` block against everything sent before it (Claude Fable 5.2, Sonnet 5.5+ and others), per-session and per-request facts come out of both `system` and the opening message. That covers date and time, the user or account line, working directory, environment, feature flags, model and client version, and instruction files only you control. Announce them a single time, either in the first user turn or in a `role: "system"` message appended after it, and report later changes as new appended messages.